**Q: I'm sending the beta header for `computer_20251124`, yet Claude Opus 5.5 rejects the tool. Shouldn't the header unlock it?**

A beta header can't add a tool version to a model that doesn't accept it. When you send an unsupported version of the computer use tool, you get a 400 even if the matching header is present. With Claude Opus 5.5 on the Claude API, the `invalid_request_error` message opens like this:

```text
'claude-opus-5-5' does not support tool types: computer_20251124.
```

The mismatch is between the model and the tool version, so change the version you send. On models that support it, the computer use toolset `computer_toolset_20260801` replaces `computer_20251124`, along with some further migration changes.